**Q: I figured a compaction block is just text, so I tidied its wording before sending it back to the Claude API. Now I get a 400. Is editing it not allowed?**

The Messages API (`POST /v1/messages`) checks a `compaction` block that you send back, and an altered block fails those checks. Three HTTP 400 codes cover them:

- `compaction_content_mismatch`: the block's `content` differs from the text that its `signature` recorded. Rewording the text leads here.
- `compaction_signature_invalid`: the block's `signature` does not verify.
- `compaction_tool_changes_mismatch`: the block's `tool_changes` differs from what was returned with the block.

Store the block as the API returned it and pass `content`, `signature` and `tool_changes` back unchanged. The value of `error.details.error_code` shows which check failed.